A board-game rules helper fetches a complete rulebook through a tool on the first question. Players then ask many follow-ups, and the same long text travels with each later request. The developer would like that text cached but believes the SDK's automatic loop sends tool output back untouched.

The Claude SDK tool runner (beta) supports result modification: code can mutate a tool result before it goes back to Claude. One use is prompt caching. Take the rulebook result and add `cache_control` to it before the runner sends it on.

The hook isn't limited to caching. It can also transform the output, so the developer could drop the rulebook's credits page or reformat its scoring tables in the same step. This happens on the runner, which continues to call the API, execute tools and repeat until Claude stops calling them, with no manual loop needed.